# Troubleshooting: Plugin ID Passed to the Wrong Argument (Anthropic Go SDK)

**Symptom.** A Go program calls a method nested under `client.Organization.Plugins` in the Anthropic Go SDK. It compiles, but the plugin ID lands in the `{version}` or `{target}` part of the URL.

**Cause.** Four nested methods take a positional string that is not the plugin ID. A plugin ID, a version and a target are all of type `string`, so the compiler accepts the mix-up.

- `Versions.Get(ctx, version, params)` expects the version. It calls GET /v1/organizations/plugins/{plugin_id}/versions/{version} with `anthropic.OrganizationPluginVersionGetParams` and returns `*anthropic.PluginVersion`.
- `Versions.Download(ctx, version, params)` expects the version too. It calls GET on that path plus `/content`, takes `anthropic.OrganizationPluginVersionDownloadParams`, and returns a raw `*http.Response`.
- `InstallationSettings.Update(ctx, target, params)` expects the target. It sends POST with `anthropic.OrganizationPluginInstallationSettingUpdateParams` and returns `*anthropic.PluginInstallationSetting`.
- `InstallationSettings.Remove(ctx, target, body)` also expects the target. It sends DELETE with `anthropic.OrganizationPluginInstallationSettingRemoveParams` and returns `*anthropic.DeletedPluginInstallationSetting`.

The last two share the path /v1/organizations/plugins/{plugin_id}/installation_settings/{target}.

**Why it is easy to miss.** A neighboring method really does take the plugin ID. `InstallationSettings.List(ctx, pluginID, query)` calls GET /v1/organizations/plugins/{plugin_id}/installation_settings with `anthropic.OrganizationPluginInstallationSettingListParams` and returns `*pagination.PageCursor[anthropic.PluginInstallationSetting]`. Copying that call and renaming the method carries the wrong value along.

**Fix.** For these five methods, pass the value of the last placeholder in the path.

```go
// Wrong: pluginID sits where the target belongs.
setting, err := client.Organization.Plugins.InstallationSettings.Update(ctx, pluginID, updateParams)

// Right.
setting, err = client.Organization.Plugins.InstallationSettings.Update(ctx, target, updateParams)
```